**A valid model ID is not offered everywhere on Google Cloud**

Having the correct Agent Platform ID for a Claude model does not establish that a particular region offers it, since the lineup on Claude Models on Google Cloud (Google managed) varies by region. Before committing to a model and region pair, a developer can confirm it in two places. One is a search for "Claude" in Model Garden at cloud.google.com/model-garden, and the other is Google Cloud's page titled Anthropic Claude models on Agent Platform.